`sshHostCommands` takes an array of objects, each describing a Claude Desktop SSH connection whose host is printed by a command. Three fields are required: `id`, `name`, and `command`. Two are optional: `sshIdentityFile` and `startDirectory`.

```json
{
  "sshHostCommands": [
    {
      "id": "devbox",
      "name": "Dev box",
      "command": "acme-dev create"
    }
  ]
}
```

Here `acme-dev create` stands for your own tool. Desktop doesn't read `command` as shell syntax, so pipes and variables don't work. Write a program and its arguments, and on Windows start with the program's full path. The key needs Desktop v3.6556.0 (macOS, Linux) or v4.16336.0 (Windows) or later and a Claude account.